**Newbie question: what do "parent organization" and "linked organization" mean in Claude Enterprise, and why does it matter for compliance keys?**

A Claude Enterprise tenant has one **parent organization**, which centralizes identity, SSO and SCIM for every workload organization beneath it. Those workload organizations are its **linked organizations**.

The parent carries no workloads, no Claude API keys and no Admin API keys, and it doesn't appear in Claude Console (`platform.claude.com`) at all. That has a practical effect when you set up the Claude Compliance API: Compliance Access Keys are created in claude.ai under **Organization settings**, not in Claude Console. If you sign in to the Console and can't find the parent in it, that is expected.